**Why starting fresh may be the only choice in a Claude domain claim**

Some users whose personal Claude account is closing under an Enterprise domain claim can't carry data into the organization's workspace at all. For them, exporting ahead of the deadline is the way to keep a copy, though artifacts and originally uploaded files won't be in it. Their paid subscription is handled no differently from anyone else's. The "Bring what you can" option is missing in this case because the organization has enabled HIPAA readiness or customer-managed encryption keys (CMEK).